`usage` is the object in a Messages API response where Claude reports the tokens a request used, and it is the place to look for requests that token counting cannot handle. Those include requests with the web search, web fetch, code execution or tool search server tools, and requests that use MCP servers. Sending any of these to `messages/count_tokens` returns an `invalid_request_error`, so their token use is read from the response once the message has been created.